**How do we keep track of what our first Claude users are learning? I don't want the pilot at our nonprofit to just fizzle out with no record.**

Three practices are recommended for the Activation phase of a Claude for nonprofits rollout, the stage devoted to first users and early wins. Launch Slack or Teams channels so that discussion is ongoing. Host 30-day retrospectives to capture lessons learned. Send baseline surveys to track progress and use cases. The 3–5 champion team members whom you recruit in this phase supply pilot feedback, and you can also ask Claude itself to help with planning, for example by designing a 30-day pilot plan.